A timer kills any grant-search job that runs longer than twenty minutes. The nonprofit's developer added it to an agent on Claude Managed Agents as a stand-in for cost control, but minutes turned out to be a poor proxy: some short jobs were expensive, and some long ones were cheap and got cut off early.

A session budget measures the thing the developer cares about, which is money. It puts a hard dollar cap on a Claude Managed Agents session, and the limit applies to that session. The amount is given in cents, so "500" means $5, and a $2 ceiling per grant search is "200".

Session budgets belong among the tradeoffs on Claude Platform, the levers that exchange cost for intelligence, so the developer picks an amount that leaves room for a normal search. Setup instructions are at platform.claude.com/docs/en/managed-agents/budgets.